Marta designs the database for a travel agency's reporting tool. She gave the column that records where each agent run lives room for a short code, and she wants to confirm the format before shipping.

The value comes from `environment_id` in the response of Get Session (Amazon Bedrock), the beta Claude API endpoint that retrieves a Managed Agents session through `GET /anthropic/v1/sessions/{session_id}`. In the sample response, that field holds a `bedrock-agentcore` runtime ARN, meaning an Amazon Resource Name:

```json
"environment_id": "arn:aws:bedrock-agentcore:us-east-1:111122223333:runtime/example-sandbox-a1b2c3d4e5"
```

That shape is unlike the sample's session `id`, which starts with `sesn_`. The ARN includes the service name `bedrock-agentcore`, the region `us-east-1` and a `runtime/` segment, with colons and a slash as separators. Marta widens the column and stores the whole string unchanged.